**Q: Can someone attack an agent just to run up its bill?**

Yes. Anthropic's "Zero Trust for AI Agents" guide lists this under resource exhaustion attacks, which exploit the automated nature of agent operations. The mechanism it names is loop amplification: the AI agent is caused to call costly APIs repeatedly. The guide gives two possible outcomes, denial-of-service conditions and billing spikes. Resource exhaustion belongs to the guide's category of tool and resource misuse, together with tool poisoning and tool chaining attacks.